Priya, a backend developer, wired a natural-language reporting tool to her database, and it crashes whenever no working SQL comes back. She uses the Python self-improvement loop from the Claude Cookbook guide "Text to SQL with Claude" (published September 23, 2024). Its function `generate_prompt_with_self_improvement(query, max_attempts=3)` asks Claude for SQL, runs it, and retries with the error message if execution fails.

On success the function returns the SQL and its result. When every attempt fails, it returns `None, None`. Her code therefore has to check the first value before it prints anything:

```python
final_sql, result = generate_prompt_with_self_improvement(user_query)
if final_sql:
    print("\nFinal SQL query:")
    print(final_sql)
    print("\nQuery result:")
    display(result)
else:
    print("Failed to generate a valid SQL query.")
```

Here `display` comes from `IPython.display`. With the `if final_sql:` check, an exhausted retry budget produces a clear message instead of an attempt to show an empty result.